# Description and Body in SKILL.md: A Comparison

SKILL.md is the required file of any skill, a package that extends Claude's capabilities. The skill-creator skill in Anthropic's financial-services repository (financial-analysis plugin) gives different jobs to two of its parts: the `description` field in the YAML frontmatter, and the Markdown body below it.

| | `description` field | Body |
|---|---|---|
| Loading | Always in context, as part of the metadata | Loaded only after the skill triggers |
| Purpose | Primary triggering mechanism | Instructions for using the skill and its bundled resources |
| "When to use" information | All of it belongs here | Does not belong here |

The difference in loading explains the placement rule. According to the skill-creator skill, the description helps Claude understand when to use a skill, so it should say what the skill does and name specific triggers or contexts. A "When to Use This Skill" section in the body is not helpful to Claude, since the body arrives after triggering has already happened.

The sample description for a `docx` skill shows the pattern. It begins with capabilities: "Comprehensive document creation, editing, and analysis with support for tracked changes, comments, formatting preservation, and text extraction." It continues with "Use when Claude needs to work with professional documents (.docx files) for:" and numbers the triggers, which are creating new documents, modifying or editing content, working with tracked changes, and adding comments or any other document tasks.

Both parts share a reader. The skill-creator skill reminds the author that another instance of Claude will use the skill, and asks for information that is beneficial and non-obvious to Claude, such as procedural knowledge, domain-specific details or reusable assets.